Step 6 of the `/claim-chart` skill in Anthropic's claude-for-legal repository sets out invalidity thresholds and applies only to patent invalidity charts. Its first threshold separates two grounds. Anticipation under §102 requires every claim element in a single prior-art reference. In the skill's words, "Partial across references is §103," so a claim whose elements are only partly found in each of several references is charted as an obviousness case.